**Q: I always assumed a 429 from the Claude Messages API just meant we were sending too fast. Can it be about money?**

Yes. Two of the HTTP 429 error codes on `POST /v1/messages` concern spend:

- `contract_spend_limit_reached` means the organization has reached the spend limit of its contract.
- `enforced_spend_limit_reached` means the organization has crossed the monthly API usage threshold of its API tier.

One limit comes from a contract and the other from the API tier, so read `error.details.error_code` in the response body to see which you hit. Other 429 codes have different causes: `ramp_limit_exceeded` concerns how fast usage grows, and `schema_compilation_rate_limit_exceeded` concerns compiling JSON schemas.